**Which notification types can a Claude Code hook filter on?**

The hooks reference of the claude-automation-recommender skill, part of the claude-code-setup plugin in anthropics/claude-plugins-official, lists four. A Notification hook runs when Claude Code sends a notification, and a matcher is the value that filters it by notification type. The four matchers that the skill names are:

- `permission_prompt`
- `idle_prompt`
- `auth_success`
- `elicitation_dialog`

Each one goes in the `matcher` field of an entry under `Notification`, as in this configuration, which plays a sound:

```json
{
  "hooks": {
    "Notification": [
      {
        "matcher": "permission_prompt",
        "hooks": [
          {
            "type": "command",
            "command": "afplay /System/Library/Sounds/Ping.aiff"
          }
        ]
      }
    ]
  }
}
```